# Annotated listing: an OpenTelemetry bootstrap file for the Anthropic Ruby SDK

Below is a short file that prepares tracing for Claude API calls in Ruby, followed by notes on each marked part. Spans, the records that OpenTelemetry keeps for individual operations, end up on the console.

```ruby
require "anthropic"           # A
require "opentelemetry/sdk"   # A

OpenTelemetry::SDK.configure do |config|                          # B
  config.add_span_processor(                                      # C
    OpenTelemetry::SDK::Trace::Export::SimpleSpanProcessor.new(
      OpenTelemetry::SDK::Trace::Export::ConsoleSpanExporter.new  # D
    )
  )
end

client = Anthropic::Client.new  # E
```

**A.** Both libraries are loaded first: the Anthropic SDK and the OpenTelemetry SDK.

**B.** This block registers the tracer provider. It needs to run before the first call that should be traced.

**C.** The argument to `config.add_span_processor` is a processor, here a `SimpleSpanProcessor`.

**D.** The exporter goes inside the processor's constructor. `ConsoleSpanExporter` is the piece responsible for printing every span to the console.

**E.** In the minimal setup, the client is constructed without any tracing arguments.

## A more explicit version of line E

The constructor also accepts an `open_telemetry:` hash:

```ruby
client = Anthropic::Client.new(
  open_telemetry: {
    tracer_provider: OpenTelemetry.tracer_provider,
    traces: {content_mode: :content}
  }
)
```

Two keys appear here at different depths. `tracer_provider:` sits directly in the hash and hands the client a provider by name, in this case `OpenTelemetry.tracer_provider`. The content mode is one level further in: `content_mode:` belongs to the `traces:` hash, and its value is the Ruby symbol `:content`, with a leading colon and no quotation marks.